**Creating a credential vault from the shell**

From a terminal with `ANTHROPIC_API_KEY` set, one curl command is enough to create a vault that holds credentials for agents in the Claude API's Managed Agents beta. The key goes in the `Authorization: Bearer` header, and the JSON body carries the required `display_name` and the optional `metadata`.

```bash
curl https://api.anthropic.com/v1/vaults \
    -H 'Content-Type: application/json' \
    -H 'anthropic-version: 2026-10-21' \
    -H 'anthropic-beta: managed-agents-2026-04-01' \
    -H "Authorization: Bearer $ANTHROPIC_API_KEY" \
    -d '{"display_name": "Example vault", "metadata": {"environment": "production"}}'
```

This call uses the Create a Vault endpoint, `POST /v1/vaults`.